**Replay in the SDK thread helper, and when it doesn't stick**

Replay is the SDK message thread helper's recovery step: after a `thread_not_found` 404, it sends the full conversation to start a new message thread (beta server-side storage on the Messages API). When the continue request directly after that replay gets `thread_not_found` again, the API can't store this conversation. A helper created with `continue_unthreaded` then sends that turn and all later ones without `thread`. A helper created without the setting replays the entire conversation on every turn.